Looking up current rates and doing real calculations requires tools and a place to run them. In Anthropic's copilot-kit-ag-ui quickstart, these come from the built-in Managed Agents toolset (bash, files, web search) and from a workspace in a container that Anthropic hosts along with the agent loop. The app does not resend the chat history on every run: the session holds conversation state server-side, so only the latest user message goes out. The one agent that does this work uses the `claude-fable-5` model and is named `financial-assistant`.